Each time the museum's curators add something to their shared collection of Claude add-ons, a developer sets its availability one item at a time. The museum group is on Claude Enterprise, and its collection is a plugin marketplace, so the Plugins API can set a default for that marketplace's plugins instead.

The developer finds the marketplace's ID with `GET /v1/organizations/plugin_marketplaces` and confirms it with `GET /v1/organizations/plugin_marketplaces/{marketplace_id}`. Then `POST /v1/organizations/plugin_marketplaces/{marketplace_id}` sets the default installation setting, the setting that governs who can use a plugin. The calls use an Enterprise Admin API key; the two reads accept `read:plugins`, and the `POST` accepts `write:plugins`.

If the curators later want a second marketplace, the script cannot make it. Creating a marketplace, connecting it to a repository and deleting it all happen in claude.ai, not through this API.